As caller values in `allowed_callers`, the array that lists who may invoke a Claude API tool, `"code_execution_20260120"` and `"code_execution_20260521"` mean the same thing. The API accepts either string. A tool defined with the line below works when the request declares the `code_execution_20260521` tool, despite the different date:

```json
"allowed_callers": ["code_execution_20260120"]
```

The match runs the other way as well. A tool listing `"code_execution_20260521"` is satisfied by a request that declares the `code_execution_20260120` version of the code execution tool.